**Q: Changed `workspace_id` from staging to production, kept the same staging-scoped API key, and now the provider errors. Bug?**

That's intended. In the Anthropic Terraform provider, the credential decides which workspace the provider acts in, and `workspace_id` is a check against it. Your key acts in staging while the block expects production, so the provider stops with an error. Use a credential that acts in production.

One kind of credential behaves differently. A personal or service account key scoped to the organization, rather than to one workspace, acts in whichever workspace `workspace_id` names. Even then, the provider stops with an error if the key can't use that workspace.